Seeing every device and location with a login, noticing an unfamiliar session that may point to unauthorized access, and cutting off a suspicious session are three things that a Claude account holder can do from Settings > Account. Earlier, an account's active sessions could not be seen at all. The feature that added these abilities is session management, and its terminations leave Claude Code logged in.